Keeping a custom tool's permission policy that was set outside Terraform takes one of two steps: writing the policy into the configuration, or listing it under `ignore_changes`. Skipping both means the next plan returns the tool to `always_allow`. The cause is a default on `anthropic_beta_agent` in the Anthropic Terraform provider from release 0.2.0 onward, where an omitted `permission_policy` on a custom tool becomes `{ always_allow = {} }` and is planned, sent, saved and displayed in the plan.